Claude Tag, Anthropic's product that brings Claude into chat tools like Slack, does two kinds of checking in the company's marketing legal review channel. It can spot issues for legal, such as unsubstantiated marketing claims. It can also help check factual statements in the marketing content, because in that channel it has access to the company Slack, an internal knowledge index and the public web. Anthropic described this setup on August 28, 2026.